**I'm guessing grading in Pratham's Anytime Testing Machine was accurate as soon as they plugged Claude in. Right?**

It was not. When Pratham and Anthropic began work on the Anytime Testing Machine, Pratham's practice assessment system, grading accuracy was around 30% as measured against expert-reviewed benchmarks. The two teams met one to two times per week over several months, and the work went beyond integrating the model: they calibrated every stage of the pipeline. Iterative prompt refinement and evaluation design raised the figure to roughly 80%. The Claude case study on Pratham describes that result as roughly 80% alignment with content experts on rubric-based scoring.